**Example: a `PreToolUse` hook with `onFailure` in `.claude/settings.json`**

`PreToolUse` is the Claude Code hook event that fires before a tool call. The configuration below, placed in `.claude/settings.json`, matches the Bash tool and runs the project script `check-command.js` with `node` ahead of every Bash call. Because the hook sets `"onFailure": "block"` (Claude Code v2.1.295 or later), a failure of the script blocks the command.

```json
{
  "hooks": {
    "PreToolUse": [
      {
        "matcher": "Bash",
        "hooks": [
          {
            "type": "command",
            "command": "node",
            "args": ["${CLAUDE_PROJECT_DIR}/.claude/hooks/check-command.js"],
            "onFailure": "block"
          }
        ]
      }
    ]
  }
}
```